A contractor, Lucía, inherits a shell script that posts to /v1/organizations/federation_issuers and then fetches the same URL to print what exists. Her client wants it rewritten as a Go program.

Both requests have typed equivalents in the Anthropic Go SDK's beta service `client.Beta.Organization.Federation.Issuers`, where a federation issuer is represented by `anthropic.BetaFederationIssuer`. `New` takes `anthropic.BetaOrganizationFederationIssuerNewParams`, sends the POST, and returns `*anthropic.BetaFederationIssuer`. `List` takes `anthropic.BetaOrganizationFederationIssuerListParams`, sends GET to that path, and returns `*pagination.PageCursor[anthropic.BetaFederationIssuer]`. Neither method needs an issuer ID. In this rewrite, `client` is the SDK client and `ctx` is a `context.Context`.

```go
var create anthropic.BetaOrganizationFederationIssuerNewParams // fill in first
issuer, err := client.Beta.Organization.Federation.Issuers.New(ctx, create)

var list anthropic.BetaOrganizationFederationIssuerListParams
issuers, err := client.Beta.Organization.Federation.Issuers.List(ctx, list)
```